**Choosing a Claude Managed Agents example in the Anthropic Terraform provider**

Six example configurations for Claude Managed Agents sit under `examples/managed-agents/` in the `anthropics/terraform-provider-anthropic` repository. The questions below lead to the one that fits.

**Do you want a first configuration to try?** Pick `quickstart`, which creates two things: an environment and an agent.

**Should the agent run on a timetable?** Use `scheduled-deployment`. Its agent runs on a cron schedule.

**Does one agent need many attached pieces?** Look at `coding-agent`. It creates an agent with MCP (Model Context Protocol) servers, a vault, a skill, a memory store, and a custom tool.

**Is the design a team of agents?** The `multi-agent-team` example sets up a coordinator agent with two specialists.

**Must resources be created under more than one identity?** Choose `multiple-identities`, which creates resources under three identities. It does so with aliased provider blocks, meaning several provider blocks in one configuration that are told apart by alias.

**Are you working on Amazon Bedrock?** Take `bedrock`, which creates an agent, a memory store, and a memory there. It needs AWS credentials, and its variables are `aws_account_id`, `aws_region`, and `agent_role_arn` in place of `organization_id`.

Two pairs are easy to confuse. `multi-agent-team` is about several agents, whereas `multiple-identities` is about the identities under which resources are created. Both `coding-agent` and `bedrock` create a memory store, and `bedrock` also lists a memory among the resources it creates.